**Q: Google Cloud, Anthropic managed. Which host and credentials for deleting a Claude user profile?**

The host is `claude.googleapis.com`, and the credential is an access token printed by the gcloud CLI and passed as the bearer token. The Delete User Profile path, `/v1/user_profiles/{user_profile_id}` from the beta section of the Claude API reference, comes after a prefix that names your project and the `global` location:

```bash
curl https://claude.googleapis.com/v1/projects/$ANTHROPIC_GOOGLE_CLOUD_PROJECT/locations/global/claudeOrganization/invoke/v1/user_profiles/$USER_PROFILE_ID \
    -X DELETE \
    -H 'anthropic-version: 2026-10-21' \
    -H "Authorization: Bearer $(gcloud auth application-default print-access-token)"
```

Set `ANTHROPIC_GOOGLE_CLOUD_PROJECT` to your project and `USER_PROFILE_ID` to the `uprof_...` ID. Your application should stop sending that ID before the delete.